`default_config` belongs to an individual `mcp_toolset`, so in a multi-server request through the MCP connector (beta) of the Claude Messages API it affects the tools of one Model Context Protocol (MCP) server. Below, loading is deferred for `mcp-server-2`, while the toolset for `mcp-server-1` stays plain:

```json
{
  "tools": [
    { "type": "mcp_toolset", "mcp_server_name": "mcp-server-1" },
    {
      "type": "mcp_toolset",
      "mcp_server_name": "mcp-server-2",
      "default_config": { "defer_loading": true }
    }
  ]
}
```

Connection details are separate too: every definition in `mcp_servers` has its own `url`, `name` and `authorization_token`.